**Troubleshooting: a large tool result is still in my Claude API agent's context**

*Symptom 1: prompt caching is on, but the context is as large as before.*

Caching reuses tokens between turns; it does not reduce the size of the context window. In the unmanaged agent run from the Claude Cookbook's cost optimization notebook (August 9, 2026, on an Opus model), a ledger of about 135K tokens went into the cache a single time, and each subsequent turn still showed cache reads of roughly 148K to 153K tokens. Removing the content takes context editing, which uses the beta flag `context-management-2025-06-27`.

*Symptom 2: `clear_tool_uses` is configured, yet the result survives several turns.*

That is how the edit works. `clear_tool_uses` waits for the token threshold that you set as its trigger, and only when the conversation passes that value does the API strip older tool results, ahead of the request reaching the model. In the same notebook, a run with a 150K trigger held 148,560 tokens on turn 2, when the ledger arrived, and 149,850 on turn 5. Accumulated results then pushed the total over the line, and turn 6 held 14,799 tokens.

*Symptom 3: cache reads fall away on the turn where a clear happens.*

A clear invalidates the prompt cache from the point of the edit onward. Turn 6 of the 150K run read 0 tokens from cache and wrote 14,797. If this pattern shows up often, raise the trigger until clears become infrequent.